Claude Code offers two authentication methods for Claude Platform on AWS, the Anthropic-operated Claude API with AWS authentication and billing. The first is AWS credentials with SigV4: Claude Code authenticates as an IAM principal and takes its credentials from the standard AWS credential chain. The second is a workspace API key, a long-lived key generated in the AWS Console, which is useful when you don't want to manage federated AWS credentials. Choose the method that fits how your team manages access.